An upgrade of self-hosted Claude Managed Agents that includes a database migration can't have that migration undone, so a Kubernetes operator takes an encrypted backup before starting the new release. The result is a file named for the old release's number, `cma_server-<old-version>.dump.age`, encrypted with the public key in `cma-backup.agepub`. Producing it takes two commands, `set -o pipefail` first and then a pipeline from `pg_dump` to `age` with `PGSSLMODE=require` set:

```bash
set -o pipefail
PGSSLMODE=require pg_dump -d '<connection-string>' -Fc \
 | age -r "$(cat cma-backup.agepub)" -o cma_server-<old-version>.dump.age
```